Append only, edit nothing, and keep to one summary request at a time: a Claude API application follows these constraints whenever a summary is being produced and the user is still talking. New turns go onto the end of the complete history, earlier messages stay untouched even if a correction looks tempting, and the next summary request is held back until the current one is swapped in or fails. These are the rules for the waiting period of background compaction, also called async compaction, which is in beta.